**The preserved-thinking behavior field as a production hazard**

The preserved-thinking behavior field, set to `drop_block` or `error`, enforces the Claude API's check on exactly the requests that carry it. That scope lets a replayed test request be checked while the rest of production is untouched. It also makes the field dangerous in production code: every request carrying it is enforced, and each conversation that breaks today on a model such as Claude Fable 5.1 starts losing its reasoning, or failing, at once. Ship it only after the harness's edits to earlier turns have been fixed.